Two line items can surprise a team reviewing spend after it starts requesting schema-shaped JSON from the Claude API. One is a small rise in input tokens that the team's own prompts don't account for: the platform adds a system prompt describing the expected format, priced the same way as any system prompt. The other is a possible charge for a request whose answer didn't fit the schema, which is rare. Both come with structured outputs, the feature that makes Claude's responses follow a schema.